An engineering lead, Paul, runs a paid Claude Console organization. His developers use Opus 5, Opus 5.5 and Fable 5.2 in Claude Code, and he assumes that paying the bill is enough to give all of them quicker responses.

Fast mode, toggled with `/fast`, supports all three models on the Anthropic API, but Console organizations face a further condition that differs by model.

For Opus 5, where fast mode is in research preview, the organization must have fast mode access provisioned. Until it does, fast mode requests on Opus 5 hit the fast mode rate limit and fall back to standard speed.

For Fable 5.2 and Opus 5.5, fast mode also depends on the organization's usage tier.

Paul therefore checks two things: provisioned access for the Opus 5 users, and the usage tier for those on the other two models.